**Where's the spend against a shared group budget recorded? And in what unit?**

Look at the `pooled_spend` table, which the Claude apps gateway keeps from v2.1.316. A pooled budget gives a whole group one monthly budget, as opposed to a group cap, which is a per-seat default each member inherits. The `pooled_spend` table records each group's monthly spend against that pooled budget, in cents. Its retention comes from `admin.spend_retention_months`, which defaults to 13 and also applies to the per-principal `spend` table. The budget's configuration is stored separately in `spend_limits` and stays until deleted via the API. Pooled budgets require v2.1.316 or later on each gateway replica.